Run a set of standardized test tickets through your Claude-based support router at regular intervals and look at how steadily the classifications hold. A rate of at least 95 percent is the goal for this recurring check, which matters because dependable routing requires similar tickets to be treated alike over time. Among the success criteria for LLM ticket routing, this measure is called classification consistency.